**Q: What is StoreConnect Agent Skills? I came across the name while browsing Claude plugins.**

StoreConnect Agent Skills is a plugin listed in the Claude marketplace at claude.com/marketplace/plugins/storeconnect-agent-skills. Its listing describes it as "Portable skills and specialist agents for building, reviewing, and operating StoreConnect storefronts and point of sale (POS)." That scope covers three kinds of work: creating things, auditing them and running them. It also covers two parts of StoreConnect, the storefront and the POS. Besides the skills and agents, the plugin contains a connector to mcp.storeconnect.com and three slash commands, `/sc-auth`, `/sc-publish` and `/sc-theme-review`. The marketplace page has an "Add to Claude" link.